The owner of a furniture-assembly help bot wants a monthly figure for money lost to broken prompt reuse, and plans to multiply a token count from the cache report by a price.

The count comes from cache diagnostics on the Claude API. Its four `*_changed` reason types (`model_changed`, `system_changed`, `tools_changed`, `messages_changed`) carry an integer, `cache_missed_input_tokens`:

```json
"diagnostics": {
  "cache_miss_reason": {
    "type": "system_changed",
    "cache_missed_input_tokens": 41850
  }
}
```

It estimates how many input tokens fell after the divergence point, which indicates how much cacheable prefix was lost. The number is derived from byte lengths before tokenization, so it is a magnitude indicator and not a billing number. It can differ from `usage.input_tokens` and occasionally exceed it. The owner can use it to tell large losses from small ones, but should leave it out of cost totals.